**So `/wasted-spend` in Windsor.ai for Paid Media looks at all my platforms but waits for my OK before touching anything. Correct?**

Correct on both counts. The `/wasted-spend` command belongs to Windsor.ai for Paid Media, a Claude marketplace plugin made by Windsor.ai. It finds ad spend that is not converting across all connected ad platforms, and it fixes that spend only after you approve. Its reach is wider than that of the plugin's `/search-terms` command, which is concerned with Google Ads search terms that spend without converting and pushes them as negative keywords after confirmation.